**Q: I'd like to log every desktop action, and later maybe ship them all to a remote machine. Do I have to wrap each tool method separately?**

One override covers both. In the Anthropic Python SDK's computer toolset, your subclass of the beta class `BetaAbstractComputerToolset20260801` can override `execute(context, name, input)`. Call `super().execute(...)` inside it to run your own code around every call, or leave out `super()` and forward each call to a remote desktop yourself.

```py
def execute(self, context, name, input):
    print("running", name)
    return super().execute(context, name, input)
```

Mind the order: `execute` runs after the `confirm` approval callback, so an input you alter there is checked by nothing. The override also marks every tool as served, so disable the unsupported ones through the `configs` option.